While pruning unused agents at a sheet-music store, an engineer archives one and deletes another. Both turn out to power recurring jobs. One job shows as archived at once, the other looks healthy until its next firing time, and the failure list is empty for both.

Each job is a scheduled deployment, the cron-driven feature of Claude Managed Agents (beta header `managed-agents-2026-04-01`), and the timing depends on what happened to its agent:

- **Agent archived:** the deployment is archived automatically in the same operation.
- **Agent deleted:** the next scheduled trigger detects the missing agent and archives the deployment then.

Either way, no deployment run (the record normally written for a trigger attempt) is recorded and no further sessions are created, so monitoring built on failed runs sees nothing. Archiving is terminal, and neither deployment can be modified afterward. For a reversible stop, call `client.beta.deployments.pause(id)` in the Python SDK and leave the agent alone.